`rate_limit_error` is the error type on a Claude API 429 caused by a ramp limit, the cap on how fast token usage on a model can grow. Ordinary rate limit errors carry that same type. On the Messages API, the ramp limit response is identified by `error.details.error_code`, shown in this excerpt:

```json
{
  "error": {
    "details": {
      "error_code": "ramp_limit_exceeded"
    }
  }
}
```

Check that field to tell the two responses apart.